The Access Transparency transparency log (beta) never expires, and Anthropic does not delete entries from it. It survives when the organization stops using Access Transparency and even after the organization is deleted. Entry bundles, which contain the leaf fields of every event (the fields serialized into the log), keep those fields for the log's whole lifetime. After disenrollment, the same Compliance API endpoints still serve the log, and enabling Access Transparency again continues that same log.